**I set `DANGEROUSLY_OMIT_AUTH=yes` and the MCP Inspector still wants its token. Why?**

The value `yes` is not recognized. The MCP Inspector's web backend turns off the token check on its `/api/*` routes only when `DANGEROUSLY_OMIT_AUTH` is `true` or `1`, and any other value leaves the check in place.

```bash
DANGEROUSLY_OMIT_AUTH=true mcp-inspector --web
```

That setting removes the check entirely. Never use it together with `DANGEROUSLY_BIND_ALL_INTERFACES`, the opt-in for binding a wildcard host such as `0.0.0.0`. The backend spawns processes and holds OAuth tokens, which means that anyone able to reach it can drive it. If the random per-launch token is what bothers you, pin a fixed one with `MCP_INSPECTOR_API_TOKEN` and keep the check on.